A QA engineer can't explain an odd test result. Claude was verifying a login fix on the simulated iPhone, she helpfully dismissed a pop-up midway, and now it's unclear whether the outcome came from the app or from her click.

The iOS Simulator pane in Claude Code Desktop signals when to keep hands off. She and Claude control one shared device, and while Claude is driving it, the pane shows a **Claude is using this device** badge above the screen. She should hold off tapping until the badge clears, so that the result reflects the app and not her input. After that, she can click and drag on the device screen freely.

The pane is in public beta in Claude Code Desktop on macOS, and it requires Claude Desktop v1.24012.0 or later, macOS 15 or later, and Xcode with the iOS platform.